**Does an unrelated `bash` command cause a memory sync?**

*Curious: my agent ran `ls` in the working directory and the memory store updated. Coincidence?*

No, that is how it works. A self-hosted Claude Managed Agents worker (memory stores here are in beta) has no sync timer. After every call to a tool that runs in your sandbox, such as `bash`, `read`, or a custom tool, it checks whether the sync interval has passed since its last sync. The interval is 15 seconds by default. If enough time has passed, it syncs, whether or not that call touched a memory file.

Each of these syncs moves data both ways: memories that changed in the store are written to disk, and files the agent changed are uploaded to the store.